Requests in a Message Batch may run at the same time and in no fixed sequence, so several requests sharing the same content cannot count on every one of them hitting the cache. The feature is still usable for batch work. This is why prompt caching in Claude's Message Batches API delivers cache hits on a best-effort basis only.